**Testing write access by "changing" a plugin to its own version**

It can seem harmless to try out a `write:plugins` key by telling a Claude Enterprise plugin to serve the version it serves already. If the plugin was unpinned, that test pins it irreversibly, and new uploads stop reaching members on their own. If it was pinned and had no version waiting, the test leaves every field as it was, logs no event and skips the scan check, yet it invisibly sets the pin through the API. Either way, resending the current `served_version_id` to the Plugins API's `POST /v1/organizations/plugins/{plugin_id}` does something.